**Q: Our wiki search MCP server has never had a login because only the office network could reach it. What should change before we expose it to claude.ai over a Claude Enterprise tunnel?**

Add authentication. A Claude Enterprise MCP tunnel carries requests from Claude to a private Model Context Protocol (MCP) server, but it does not authenticate callers. Require authentication with OAuth on each MCP server that you put behind the tunnel, the wiki search server included.

A private identity setup is workable too. When the OAuth authorization server also lives only inside your network, you can set up OAuth sign-in to run through the tunnel.